A travel-itinerary app has decided to let its parent company's Claude API key work inside its agents' sandboxes. The developer wants to know who has to click what, and whether the parent company must approve.

This is the trusted organizations list in Claude Managed Agents (beta), which some organizations can't use, such as those on Claude Platform on AWS. Someone with the admin role in the session's organization, the one that runs the sessions, makes the change. The parent company doesn't have to do anything.

1. Find the ID of the organization that owns the key. Call the Claude API with it from outside the sandbox and read the `anthropic-organization-id` response header.
2. On the Security page in the Claude Console, add the ID under **Trusted organizations for sandboxes**. Up to 20 can be added.
3. Start a new session, because sandboxes already running don't get the change.